**Q: I read `auto_stop` as "quit polling when the queue runs dry." Is that right for the Managed Agents self-hosted poller?**

No, that behavior belongs to `drain`. On the mid-level work poller for self-hosted environments, `auto_stop` posts a stop signal after the iterator exits. It concerns who sends the stop, not when polling ends.

Decide by ownership. If your orchestrator only claims items and launches a container for each, and that container makes the stop call, turn the option off:

- Python: `auto_stop=False` on `client.beta.environments.work.poller(...)`
- TypeScript: `autoStop: false` on `new WorkPoller({...})`
- Go: `AutoStop: param.NewOpt(false)` in `environments.WorkPollerOptions`

The same setting applies when you hand claimed items to the SDK's `handle_item()`, since that method force-stops the item itself.